An engineering administrator, Sam, has collected three sets of response instructions for Claude Code: a personal one, one for the payments repository, and one meant to sit with the company's managed settings. They're all in a notes folder, and Sam doesn't know where each belongs.

Each can become a custom output style, a Markdown file of instructions that sets Claude's role, tone, and response format for a session. Claude Code has three levels for saving these files:

- User: `~/.claude/output-styles`
- Project: `.claude/output-styles`
- Managed policy: `.claude/output-styles` inside the managed settings directory

Sam's personal file goes at the user level, the payments file at the project level, and the company file at the managed policy level. Plugins are another way to distribute them, since a plugin can ship output styles in an `output-styles/` directory.